A 100-millisecond sleep, repeated in a `while (running)` loop through `std::this_thread::sleep_for(std::chrono::milliseconds(100))`, keeps the Zoom Video SDK Linux bot example alive after it joins a session. That example comes from the Zoom plugin in anthropics/knowledge-work-plugins. Its shutdown follows three ordered calls: first `sdk->leaveSession(false)`, next `sdk->cleanup()`, and last, just before `main` returns 0, `DestroyZoomVideoSDKObj()`.